**I generated an API key in the AWS Console for Claude Platform on AWS. It goes in `ANTHROPIC_API_KEY` like any other key, right?**

Not that variable. For Claude Platform on AWS, the `ant` CLI (1.42.0 or later) takes a key generated in the AWS Console through `ANTHROPIC_AWS_API_KEY`, or you can pipe the key to `--aws-api-key-stdin`:

```sh
export AWS_REGION="<region>"
export ANTHROPIC_AWS_WORKSPACE_ID="<workspace id>"
export ANTHROPIC_AWS_API_KEY="<key from the AWS Console>"
```

The key is used instead of SigV4 signing, the default in which `ant` signs requests with whatever the AWS default credential chain finds. Leave `ANTHROPIC_API_KEY` unset, because it outranks the AWS settings. Run `ant auth status` afterwards to confirm that AWS is the active credential.